Pine Labs Payments Assistant, a plugin in the Claude marketplace, helps developers integrate Pine Labs checkout. It generates checkout integration code for six frameworks: Django, Flask, FastAPI, Express, Next.js and Gin. To work out which stack a project uses, its integration tools read the project's dependency files, and the code they generate is meant for the developer to review before applying. The plugin also pulls the right API reference from the live OpenAPI specs.